`internal_error` is the `error.type` for an unclassified pipeline failure in a dream, the research-preview Claude Managed Agents job that rebuilds a memory store from an existing store and past sessions. It differs from `timeout`, which has a stated cause: the pipeline exceeded its runtime budget. The documented error types for dreams form a non-exhaustive list, so a failed dream may carry a value other than these or the other listed ones.